Questions about the national law of Poland, Spain, Germany, Denmark, the Netherlands, Ireland or Finland, and likewise of France, Sweden, Italy, Czechia, Estonia or Slovakia, fall within the current coverage that one Claude marketplace plugin claims in its listing, alongside the law of the EU itself. Those countries are among the ones named for veriacta, the question-answering component included in the VeriActa plugin.